**Worked example: what Claude builds from an uploaded consulting case**

In Claude Academy's case interview example, a user uploads a practice case and asks Claude to set up a practice scenario. Claude responds with a full practice environment: a spreadsheet model containing extracted data and analytical frameworks, and structured guidance on what to analyze and how to approach the recommendation.

**The Excel model** in the example has five components:

| Component | Contents |
|---|---|
| Data extraction sheet | Key metrics such as revenue, costs, market data and customer segments, organized and labeled |
| Calculation sheets | Profitability by business line, margin calculations, growth projections |
| Framework templates | Break-even analysis, market sizing, competitive positioning |
| Scenario analysis | Adjustable assumption cells for testing strategies |
| Dashboard summary | Key findings and metrics that should drive the recommendation |

**The practice guide** poses key questions, including what is driving the current profitability issue, which business segment offers the best growth opportunity, what the risks are and how to mitigate them, and what success looks like in 12 months. It also lists analyses to complete: a profitability breakdown by product line, customer acquisition cost (CAC) versus lifetime value (LTV) by segment, competitive positioning and growth scenario modeling.

**The review offer** closes the reply. Claude asks the user to share the written recommendation, rough or not, and promises senior partner-level feedback on both the analytical approach and the strategic reasoning. Its stated criteria are analytical rigor, logical structure, data usage, strategic insight and practical implementability.